A developer is building a warehouse restocking agent on Claude Fable 5.2, and wants the arguments for its `create_purchase_order` tool to match a schema. The company's organization on Claude Platform uses customer-managed encryption keys. A colleague suggests asking the API to enforce the schema.

That suggestion doesn't apply here. In an organization with customer-managed encryption keys, structured outputs aren't available for Claude Fable 5.2 or Claude Mythos 5.2. The term covers both strict tool use (`strict: true`) and JSON outputs, so switching from one to the other doesn't help.

The developer should leave `strict` out and validate the tool input in the agent's own code before placing an order. Forcing the call isn't an alternative: on Claude Fable 5.2, `tool_choice` of `{"type": "any"}` or `{"type": "tool", "name": "..."}` returns a 400 `invalid_request_error`, so `tool_choice` stays `{"type": "auto"}`.